**Q: I'm new to Terraform, and I want my Claude agent on Amazon Bedrock to search only our documentation site. Is there a setting for that?**

Yes. In the Anthropic Terraform provider, the `anthropic_beta_bedrock_agent` resource has `allowed_domains`, a list of strings inside the `web_search` tool config under `tools.agent_toolset_20260401.configs`. Once it is set, web search returns only results whose host is one of the listed domains or a subdomain of one.

```terraform
web_search = {
  allowed_domains = ["docs.example.com"]
}
```

With this fragment, results come from `docs.example.com` and its subdomains, and from no other host. One restriction applies: `allowed_domains` cannot be combined with `blocked_domains`, the list that excludes domains, so a `web_search` config uses one or the other.